The `/v1/user_profiles` endpoints register end customers so that Claude requests can be attributed to them. A user profile is a record of one customer, identified by a `uprof_` ID. These endpoints are part of the Claude API, but Amazon Bedrock, Vertex AI and Microsoft Foundry don't have them. A profile therefore can't be created on any of those three platforms, and it has to come from an organization that does offer the endpoints, such as a Claude API organization.